A connector maintainer looks for her tool in a role's permission list and finds only a fragment of its name followed by a long hexadecimal string. She asks whether she can decode it. In the Anthropic Terraform provider's `anthropic_rbac_role_permissions` data source (public beta), `tool_name` under the `connector_tool` resource is the published name of the connector tool, with one exception.

When the published name contains characters outside `[a-zA-Z0-9_-]`, or collides with a reserved form, it is server-encoded into the form `{prefix}_{32-hex}`: a shortened, readable prefix of the name plus a hash. The published name is not recoverable from that value, so decoding is not possible. The encoded form is stable, however, and its prefix stays readable. For a tool whose name was encoded, a direct string comparison of `tool_name` with the published name will not match.